**Do production monitoring data or git history make any difference to the code-modernization plugin?**

Both help, and the `modernize-preflight` command covers them in Check 5, Optional context. For production telemetry, it checks whether an APM MCP server is connected, or whether batch logs and runtime exports are available. Having that telemetry enables the runtime overlay in the `assess` command. For version control, it checks whether `legacy/$system`, the directory holding the code of the system you named, is under git with real history. History matters because change frequency sharpens risk ranking.